A public GitHub issue is the wrong place to describe a security flaw in Anthropic's plugin of Claude Cowork workflows for financial advisors. Anthropic, which maintains the repository, asks that whoever discovers such a problem report it responsibly and keep it out of the public issue tracker. That request opens the security policy, SECURITY.md, of the anthropics/claude-for-financial-advisors repository, which is home to the Claude for Financial Advisors plugin.